Before a provider approved through Anthropic's Cyber Verification Program starts work for a client, it needs written authorization covering the systems in scope and must have checked who the client is and that it is legitimate. It then records the Approved End Customer, authorized scope and dates of the engagement, which Anthropic can ask to see. Using the model outside a registered engagement counts as out-of-scope traffic, and so does using it for explicit internal security efforts. These are the customer verification and engagement scoping controls for Managed Services in the Anthropic Cyber Defender Program Requirements.